The security team at a manufacturer labels documents with Microsoft Purview, and analyst Yusuf wants to be notified when a labeled document turns up in a Claude chat. His first idea was to download each attachment and inspect it himself.

The Claude Compliance API reports this in Get file metadata (`GET /v1/compliance/apps/chats/files/{claude_file_id}`). The `purview_sensitivity_labels` field holds the Microsoft Purview sensitivity labels that the file had when it was uploaded. Its value is one of Found, NotApplicable, Unreadable or NotChecked, or null when no answer is available.

The values come from unsigned text inside the file. They are a signal to alert on and not proof of how the file is classified, so Yusuf sends matches to a review queue and does not record them as confirmed classifications.